Two engineers on a logistics team disagree about their first in-chat interface for an MCP server. One wants to set up React because the company's web app uses it; the other asks whether a list of five delivery slots needs that much machinery. The widget templates in the `build-mcp-app` skill, part of the `mcp-server-dev` plugin in anthropics/claude-plugins-official, come down on the lighter side. They are framework-free on purpose. The reference's reasoning is that widgets are small enough that the hydration cost of React or Vue usually isn't worth it. The templates use plain HTML, a short `<style>` block and direct DOM calls instead, as in the picker:

```js
const li = document.createElement("li");
ul.append(li);
```

The word "usually" matters: the reference states this as a general judgment about small widgets, not as a ban on frameworks.